**Typing less when running `!` commands in Claude Code**

To repeat a shell command you've already run with `!` in the current project, type its first part and hit `Tab`, and Claude Code completes it from that history. To fill in a path, type something with a forward slash in it, like `~/` or `./src/`. A dropdown lists the files and directories that match, and `Tab` takes the suggestion. The forward slash is what to use on Windows too. These are the history-based and live file path autocomplete features of shell mode.